**Fewer data types in the bucket, same bucket**

A team using Enterprise Frontier Safeguards (beta) may decide its Amazon S3 bucket should receive Sealed Safety Data but no new Transcripts or Safety Cases. Because Sealed Safety Data still arrives there, the team must not delete the storage destination or remove the IAM roles that give Anthropic access. A single setting makes the change: on the workspace's Data retention page in the Claude Console, set **Safety Case and Transcript storage** to **Not copied to your storage**.